**Q: After updating the `ant` CLI to 2.17.0, my commands error out because `ANTHROPIC_PROFILE` points at a profile this machine doesn't have. A coworker has the same setting and no error. Bug?**

That's expected behavior. From `ant` 2.17.0, naming a nonexistent profile in `ANTHROPIC_PROFILE` is an error in the Claude API's CLI, unless `ANTHROPIC_API_KEY` or `ANTHROPIC_AUTH_TOKEN` is set. Your coworker may have one of those exported, may have the profile, or may run an older `ant`, which skips the missing profile with no note. `ant auth status` on their machine shows which credential source won.

On yours, check the spelling against the saved profiles, or create the missing one by logging in:

```sh
ant profile list
ant auth login --profile <name>
```